A TypeScript program that calls `anthropic.claude-opus-5-5` through Amazon Bedrock's `bedrock-mantle` endpoint (Claude in Amazon Bedrock) writes the region option in camelCase, `awsRegion`, while the request field stays `max_tokens`. The request is an awaited `messages.create` call. The client behind it comes from the package `@anthropic-ai/bedrock-sdk` and is named `AnthropicBedrockMantle`.

```typescript
import { AnthropicBedrockMantle } from "@anthropic-ai/bedrock-sdk";

const client = new AnthropicBedrockMantle({ awsRegion: "us-east-1" });

const reply = await client.messages.create({
  model: "anthropic.claude-opus-5-5",
  max_tokens: 1024,
  messages: [{ role: "user", content: "Explain recursion briefly." }]
});

const textBlock = reply.content.find((block) => block.type === "text");
if (textBlock) {
  console.log(textBlock.text);
}
```